**Q: What does the finished output of `/privacy-legal:dpa-review` look like?**

The dpa-review skill in Anthropic's claude-for-legal repository produces a review memo on the Data Processing Agreement. It begins with the work-product header found under `## Outputs` in `~/.claude/plugins/config/claude-for-legal/privacy-legal/CLAUDE.md`, which differs by user role. Next come the direction (processor or controller), the review date, and whether the DPA is attached to an MSA or standalone. A two-sentence bottom line says whether you can sign and what must change, followed by issue counts:

```markdown
**Issues:** [N]🟢 [N]🟡 [N]🟠 [N]🔴
```

The remaining headings are "Term-by-term", "Privacy policy consistency", "Recommended redlines" (consolidated and ready to send back) and "If they won't move".